Every Friday, the head of accounts at a subscription business tries to summarize which clients might leave. The notes from account managers outrun her, and she hears about trouble late.

Asana's Chief Customer Officer, Josh Abdulla, had the same difficulty, according to Anthropic's September 29, 2026 article on Asana. He used to produce a weekly at-risk renewals briefing for the executive team, based on updates from customer success managers (CSMs), who flagged at-risk renewals and updated accounts as conditions changed. Across thousands of customers globally, the volume made it impossible to stay current without a dedicated person synthesizing the updates. That work was tedious, and the process was reactive. Chief Product Officer Arnab Bose said, "Josh knew about problems when leaders told him, not when the data first showed it."

Asana's customer experience organization responded by building an agent, At-Risk Renewal, that produces a daily digest.